**Recipe: a tool dispatcher with the Claude API Python SDK**

This recipe runs client tools (tools executed by your own code) for Claude Sonnet 5.6 and sends the results back.

```python
import anthropic

client = anthropic.Anthropic()

def get_weather(location):
    return "15 degrees"

handlers = {"get_weather": get_weather}
tools = [{
    "name": "get_weather",
    "description": "Get the current weather for a location.",
    "input_schema": {
        "type": "object",
        "properties": {"location": {"type": "string", "description": "The city name."}},
        "required": ["location"],
    },
}]
messages = [{"role": "user", "content": "Use get_weather for Paris and for Lyon."}]

response = client.messages.create(
    model="claude-sonnet-5-6", max_tokens=16000, tools=tools, messages=messages
)
calls = [b for b in response.content if b.type == "tool_use"]

if calls:
    results = [
        {"type": "tool_result", "tool_use_id": c.id, "content": handlers[c.name](**c.input)}
        for c in calls
    ]
    messages.append({"role": "assistant", "content": response.content})
    messages.append({"role": "user", "content": results})
    response = client.messages.create(
        model="claude-sonnet-5-6", max_tokens=16000, tools=tools, messages=messages
    )
```

**The `if calls` guard.** The request leaves `tool_choice` at its default, `auto`, and asks for the tool in the prompt. Claude Sonnet 5.6 might still answer without it, so the code tests for `tool_use` blocks first.

**The `handlers` table.** Execution is your job. For each block, the code takes `name` to pick the function, `input` for its arguments and `id` to label the outcome.

**The list of calls.** Parallel tool use is on by default, so one response might ask for Paris and Lyon together. Each block needs a matching `tool_result` in the next `user` message.

**The two appends.** The `assistant` message goes first, holding the response's `content` exactly as received. The `user` message with the results follows, each `tool_use_id` repeating the `id` it answers.

**An optional addition.** Putting `"strict": true` in the tool definition turns on strict tool use, which makes every completed call match `input_schema`.